**I was told in-app AWS sign-in can't be used for Code sessions in WSL. Is that still true for Claude Desktop on 3P?**

That depends on the version. In Claude Desktop 20.10192.0 or later, in-app AWS sign-in for Amazon Bedrock also works in Code sessions in Windows Subsystem for Linux (WSL). An earlier version can refuse to start these sessions, so update the app if that is what you're seeing. One condition applies on the WSL side: Claude Code in the WSL distribution reads the AWS credentials file from the Windows drive, so the distribution must mount that drive. Distributions mount it by default.